**Q: A colleague said `CLAUDE_CODE_DISABLE_BACKGROUND_TASKS=1` is the same thing as turning off fork mode in Claude Code. True?**

Not quite. Both are ways to get Claude to wait for subagents, but this environment variable has broader effects.

With `CLAUDE_CODE_DISABLE_BACKGROUND_TASKS` set to `1`, Claude waits for subagents to finish before it continues. Background commands are switched off as well, and pressing Ctrl+B no longer moves anything to the background.

Turning fork mode off, by setting `CLAUDE_CODE_FORK_SUBAGENT` to `0`, works differently. You ask Claude to wait when you need a result first, and you can still press Ctrl+B in the terminal, or click **Run in background** in VS Code, to keep working in the meantime.